Priya manages a backend team and keeps a calendar of talks she might suggest to her engineers. She wants one about steering your own working life, and before she shares it she needs to know when it takes place and whose opinions it carries.

The webinar "DRI-ing Your Career", listed on claude.com, fits her search. Its date is October 13, 2026, from 10:00 to 11:00 AM PT. It belongs to the "Guest Lecture: Leadership in Engineering" series, and its featured speakers are Jean Hsu, VPE at Circuit & Chisel, and Cate Huston, Fractional CTO at Twill. DRI stands for Directly Responsible Individual.

The listing states that the views expressed are the speakers' own, not Anthropic's. Priya therefore attributes the session's advice to Hsu and Huston when she writes her note to the team.